**Seeing which federation rules an organization has**

When you want an inventory of the federation rules configured in your organization, send a GET request to `/v1/organizations/federation_rules` on the Claude API. This operation is named List Federation Rules and belongs to the beta organization endpoints. It can narrow the list to one federation issuer through `issuer_id`, and it delivers results in pages. Authenticate with an `org:admin` OAuth access token, since Admin API keys are refused here.